Repository memory is a feature of the Graphify plugin for Claude. It lets a user recall saved decisions and constraints, or explicitly save a note for future work. Two conditions apply. A saved note may require workspace review before normal recall returns it, and the memory features themselves depend on the plan of the user's Graphify workspace.